Calling `agents.create()` makes a new persisted agent object in Claude Managed Agents, so running it at the top of every script execution carries three costs. First, orphaned agent objects accumulate. Second, each invocation pays the latency of the create call. Third, the versioning model is defeated, since an agent is meant to be one versioned resource that is updated in place. The remedy is to run the call once during setup, persist the agent ID, and have each script run create only a session that references that ID.